**Q: What's the overall order of operations for a Zoom Contact Center integration?**

The `build-zoom-contact-center-app` skill, from the partner-built Zoom plugin in the anthropics/knowledge-work-plugins repository, describes a common lifecycle of seven steps:

1. Initialize the platform context early.
2. Build a channel item.
3. Get the service or client instance.
4. Register listeners or delegates, before any user interaction.
5. Start the flow.
6. Handle engagement state changes and context switching.
7. End the flow and release resources.

The first four steps are preparation, ending with listener registration. The flow begins at step five, state handling follows at step six, and cleanup comes last. The skill covers Contact Center apps in the Zoom client, web channel embeds and native Android and iOS SDKs.